**Briefing: what Anthropic offers and what a company owns in Claude for commerce**

*The offer.* Anthropic presents Claude for commerce as help for retail, travel, telecom, and entertainment companies that want consumer and merchant AI agents in their own app, connected to their own systems, built and deployed in weeks.

*The timeline claim.* Anthropic frames the offer around holiday revenue. Its page on claude.com says that a company can fork the repo, select an agent type, an industry, and a way to build, and be live before code freeze in time for the year's holiday traffic.

*Safety.* According to Anthropic, the safety patterns running today's largest commerce agents are built in. It names three: pricing and availability accuracy, cart and refund authority limits, and escalation to a human.

*Support terms.* The commerce agent blueprint, which is the repository that companies fork, is an open reference implementation and not a supported product. Whatever a company builds from its fork belongs to that company. Anthropic neither maintains the repository nor accepts contributions to it, and no service level agreement applies to the reference code itself.

*Anthropic's role.* Claude serves as the company's intelligence layer, Anthropic says, and is not a storefront or a checkout. Catalogs, supply chain, and the last mile are things that Anthropic says it has no interest in owning. It further states that agents built by a company contain no advertising or paid placement of Claude.